**Architecture decision record: Claude Managed Agents with a self-hosted sandbox**

**Context.** Our build agent uses Managed Agents, a beta feature, and we want to pair it with a self-hosted sandbox, also beta. We prefer to stay within AWS.

**Options.** Managed Agents exists on three platforms: the Claude API, Claude Platform on AWS and Amazon Bedrock. Vertex AI and Microsoft Foundry do not offer it. Bedrock would mean a different SDK client and a smaller feature set, and it has no self-hosted sandboxes, which are limited to the Claude API and Claude Platform on AWS.

**Decision.** We adopt Claude Platform on AWS, the Anthropic-operated platform with same-day parity.

**What we gain.** Several features that Bedrock lacks become usable. Generally available ones are web search, web fetch, code execution, Agent Skills, programmatic tool calling, `inference_geo`, Message Batches, the Files API and the Models API. In beta, at the same status as on the first-party Claude API, we get the MCP connector, the advisor tool, message threads and OpenTelemetry API spans.

**What we accept.** Parity has three exceptions for self-hosted environments on Claude Platform on AWS:

- *Credentials.* A Console environment key will not authenticate the worker. We use IAM/SigV4, and the permitted alternative is an AWS-Console API key together with `AnthropicSelfHostedEnvironmentAccess`.
- *Memory.* A session running on a self-hosted environment cannot have a memory store attached, so the agent's design leaves memory stores out.
- *Listing work.* `GET /v1/environments/{id}/work` is not supported. The other work endpoints operate, so only our planned queue dashboard, which called the list endpoint, is dropped.

**Revisit if** memory stores or the list endpoint become requirements, since both limits are stated for Claude Platform on AWS specifically.